**What comes back after creating a vault**

After a successful `POST /v1/vaults` call in the Claude API's Managed Agents beta, the response describes the new credential vault. It gives the unique identifier in `id`, the human-readable name in `display_name` and the attached key-value pairs in `metadata`. Timing information sits in `created_at`, `updated_at` and `archived_at`, and `type` holds the fixed value `"vault"`. Together these seven fields make up the `BetaManagedAgentsVault` object.